**Worked example: checking and saving one carrier with FlitIQ in Claude**

Suppose a broker with a FlitIQ Team subscription wants to review one motor carrier and keep it for later. The broker has added FlitIQ — FMCSA Carrier Intelligence, a plugin from the Claude marketplace. It is an MCP plugin, and it gives Claude access to the same data that the FlitIQ web and iOS apps use, so the conversation draws on what those apps draw on.

The plugin has seven tools, and their names line up with the steps of such a review. The order below is one possible sequence.

1. **Find the carrier.** The broker asks Claude to look the carrier up, and the tool named for searching is `flitiq_search_carrier`.
2. **Review safety.** A question about the carrier's safety scores matches `flitiq_get_safety`.
3. **Verify insurance.** For insurance, the matching tool is `flitiq_get_insurance`.
4. **Look at recent events.** Inspections and crashes have separate tools, `flitiq_get_inspections` and `flitiq_get_crashes`.
5. **Check operating authority.** The tool named for this is `flitiq_get_authority`.
6. **Save the carrier.** The seventh tool is `flitiq_save_carrier`.

The last step depends on the broker's plan. FlitIQ Pro and Team subscribers can save carriers to their FlitIQ pipeline directly from a Claude conversation, so this Team subscriber can ask Claude to save the carrier in the same conversation where the review took place. A Pro subscriber could do the same.